An edited prompt produces a new memory store for a Claude-powered app, and the eval score on that store comes out higher than before. The gain can be trusted only if it is larger than what fresh builds differ by when the prompt stays the same. Score the outputs of two or three such rebuilds and note how far apart they land. That distance, the spread across no-change rebuilds, is the floor for a one-edit effect in an eval hill-climb.